An administrator's correction is needed in one of the cases where Claude Code holds a session until the organization's settings load. The server has returned settings, but Claude Code could apply none of them in the form they were written. The user asks the administrator to fix the server-managed settings and retries afterward. Claude Code words this case as `none of the settings the server returned could be applied as written`.